The returns-analysis skill, found in Anthropic's anthropics/financial-services repository, has Claude gather operating assumptions and exit inputs for a private equity deal. Operating assumptions cover the annual revenue growth rate, the EBITDA margin trajectory, capex (capital expenditure) as a percentage of revenue, working capital changes and the debt paydown schedule. Exit inputs are the hold period in years, the exit multiple expressed as enterprise value over EBITDA (EV / EBITDA), and exit EBITDA, which is calculated from the growth assumptions.